An agent that tidies up a game studio's build scripts sometimes stops in the middle of a job. Nothing failed, yet no further output appears, and the developer suspects a hang.

The likely explanation in Claude Managed Agents is a paused tool call. When an `agent.tool_use` or `agent.mcp_tool_use` event has `evaluated_permission === "ask"`, the call is waiting for the client's decision. That happens under the `always_ask` permission policy, and also under the `auto` policy when no determination was made. An agent configured with `auto` therefore still needs handling for pauses. In the TypeScript SDK, inside the loop over `client.beta.sessions.events.stream(session.id)`, the check is:

```typescript
switch (event.type) {
  case "agent.tool_use":
  case "agent.mcp_tool_use":
    if (event.evaluated_permission === "ask") {
      // paused: send a user.tool_confirmation event
    }
    break;
}
```

The answer is a `user.tool_confirmation` event whose `result` is `"allow"` or `"deny"`.